A `server_tool_use` block with `name: "advisor"` in a streamed Messages API response announces the start of a call to the advisor tool, the beta Claude API feature that lets an executor model consult a stronger advisor model. The advisor's sub-inference is not streamed. Once the block's `content_block_stop` event arrives, the executor's stream pauses. While the advisor works, the only traffic is standard SSE `ping` keepalives, sent roughly every 30 seconds, and a short advisor call might finish without any.